# Design note: keep or remove Explore and Plan in Claude Code?

**Question.** Should our team let Claude Code delegate research to its built-in Explore and Plan subagents, or have Claude read files directly?

**Context.** A subagent is a specialized assistant that does a side task in its own context and returns only the summary. Explore searches and analyzes a codebase, and Plan designs implementations during plan mode.

**Option A: keep the defaults.** Research generates search results and file contents that nobody references again. Delegation keeps that material from flooding the main conversation. Effort also scales with the question, because Claude states a thoroughness level each time it invokes Explore:

- **quick** suits targeted lookups.
- **medium** gives balanced exploration.
- **very thorough** is for comprehensive analysis.

The trade-off is in what these two agents start with. Neither loads our CLAUDE.md files or the git status snapshot. Claude Code omits them to keep research fast and inexpensive, so conventions written in CLAUDE.md are not part of their starting context.

**Option B: remove both.** One environment variable takes out the built-in Explore and Plan and no other subagent:

```text
CLAUDE_CODE_DISABLE_EXPLORE_PLAN_AGENTS=1
```

Claude then reads and explores files itself rather than delegating to them. The setting needs Claude Code v2.1.198 or later, so every machine would have to meet that version.

**Decision.** We keep Option A for our large repository, where searches return many files and the main conversation's context is worth protecting. Option B remains available to anyone who prefers that Claude explore directly.